Underwriting by AIG Assist, the underwriting tool that AIG created with Anthropic beginning with the Claude 2.0 model, is credited with two results in Anthropic's case study on the insurer. It cut submission review time by more than 90%, and it enabled review of 100% of applicable submissions. Both figures hold for the places where the tool was deployed, not for all of AIG.